**A coworker showed me a "Memory" item in Claude's "+" menu, but mine doesn't have it. I wanted to use it to turn memory on for just one chat. What's going on?**

That option works in one direction only: it turns memory off for a single chat. It can't enable memory for a chat when memory is otherwise disabled.

Claude hides "Memory" from the "+" menu in these cases:

- Memory is already off for your account.
- Memory is already off for your organization.
- Your plan doesn't include memory.
- You're in an incognito chat.

If your account setting is the reason, the control you need is Generate memory from chats, found in Settings > Your Claude (Settings > Memory in the older Settings layout).